# Plan Review: A Draft Hill-Climb for a Claude Agent

A colleague submitted this plan for an eval hill-climb using `/claude-api hillclimb`, the loop that edits an app and re-scores it on a fixed eval:

```text
Target:        a skill file the agent reads
Wiring:        not decided
Stop rule:     until plateau, K = 2, delta below measured noise floor
Harness paths: runner script only
Edits:         add instruction paragraphs only
```

**Wiring.** Decide this now. Pasting the skill into the system prompt tests content quality alone. Going through the app's actual skill-discovery path also tests whether the model locates and applies it. Pick either, then make the runner do the same.

**K = 2.** Raise it to at least 3. The plateau rule stops after K consecutive rounds that each gain less than delta, or when a guardrail metric (one that must not worsen) regresses beyond noise, and a pair of flat rounds proves too little.

**Delta.** Move it above the noise floor. The eval cannot resolve differences that small, so the stop rule would never trigger honestly.

**Harness paths.** Add the grader and every file the eval command executes to `_state.json.harness_paths`, written relative to the repo. The runner blocks on changes made since the last `--approve-harness` run, which exposes an unreviewed edit as a halted round. It sees only the files it digests, so the grader is currently unwatched. The gate is a detector, and the session allowlist for the runner command is the boundary.

**Edits.** Drop the prose-only restriction. A helper script, code snippet or worked example is the right edit when it guides the model better.